**Our user profiles already carry other entries in `policy_attestations`. Will adding the zero data retention mark wipe them out?**

No. On Claude Platform, you offer zero data retention (ZDR) to an end customer (one of your own customers) by marking them eligible on their user profile. You call `POST /v1/user_profiles/{id}` and set only the `efs_edc_20261119` key inside `policy_attestations`. Every other key there stays as it was.

The update is a beta call with a header rule: `anthropic-beta` must carry `platform-efs-attestation-2026-11-05`, and it must not carry any beta whose name starts with `user-profiles-`.

```json
{
  "policy_attestations": {
    "efs_edc_20261119": {
      "type": "list",
      "eligibility_list_id": "elst_011CZkZEw1jJdr7oATSiWoB2"
    }
  }
}
```

Replace the `elst_` ID with the eligibility list version that you matched the customer against.